An IT administrator at a logistics company writes a nightly Python job that compares the people in the company's Anthropic organization against the HR roster. She passes `limit=10` while testing, expects ten lines of output, and gets all 240 members.

Her script is working as designed. It calls the Admin API, the part of Claude Platform that manages the organization itself. In the Python SDK, iterating over a member list fetches further pages automatically, so `limit` is the page size and does not bound the total.

```python
for user in client.beta.organization.users.list(limit=10):
    print(f"{user.id}: {user.email} ({user.role})")
```

For a roster comparison this suits her, since one loop covers every member. To look at only ten people during a test, she breaks out of the loop herself after the tenth. The `client.beta.organization` accessor is present in SDK releases from August 26, 2026 on.